**Before and after: four norms the Claude Code team rewrote**

Speaking at Code w/ Claude SF 2026, engineering director Fiona Fung contrasted the old norms of software teams with those the Claude Code team adopted once agentic coding became its default.

| Area | Before | After |
|---|---|---|
| Planning | Six-month product roadmaps | Just-in-time (JIT) planning |
| Context gathering | Find the code's author and ask | Ask Claude first |
| Code review | Humans review everything | Claude handles style, bugs and tests; humans review where domain expertise is important |
| Team makeup | Fixed roles | Blurred roles |

JIT planning takes its name from Fung's comparison with JIT compiling and means doing just the right amount at the right time. Discussion moved from design docs into pull requests (PRs) or prototypes, product reviews were few, and the team prototyped, put many internal users on the result and acted on their feedback.

For context gathering, Fung said that "Who made this change?" no longer sufficed, since every PR had Claude's assistance. The team went a level deeper to the real need, such as the cause of a regression, an expert for a customer question or the background to a decision, and considered whether Claude could answer directly with more data and context.

In review, described as "trust but verify," the team relied heavily on Code Review. Claude took on style and linting, PR feedback requests, bug fixes before a full commit, and added tests. A legal partner weighed risk tolerance, domain experts covered trust boundaries and security-sensitive code, and product managers (PMs) and designers brought product sense and taste.

Roles shifted in both directions. PMs coded a lot, nontraditional coders did more engineering, and engineers picked up content and design, work traditionally outside the technical side.